When a campaign shows low impressions or low reach, the problem belongs to the Awareness stage of the funnel, and the things to adjust are budget, targeting, channel mix and creative format. Low CTR (click-through rate) or low engagement points instead to the Interest stage, where ad creative, headlines, content hooks and audience targeting are what to change. Both pairings come from the funnel-stage table in the performance-report skill of Anthropic's Marketing plugin.